Volunteer sign-ups reach a food bank as free-form text messages, and its small backend posts raw JSON to `https://api.anthropic.com/v1/messages`. The developer wants each person's name and email address as fields but is unsure where in the request body a description of those fields belongs.

JSON outputs, a structured outputs feature on Claude Platform, take the schema in `output_config.format` with `type: "json_schema"`:

```json
{
  "model": "claude-opus-5-6",
  "max_tokens": 1024,
  "messages": [
    {"role": "user", "content": "Extract the volunteer's details: I'm Ana Ruiz, ana@example.com, free on Saturdays."}
  ],
  "output_config": {
    "format": {
      "type": "json_schema",
      "schema": {
        "type": "object",
        "properties": {
          "name": {"type": "string"},
          "email": {"type": "string"}
        },
        "required": ["name", "email"],
        "additionalProperties": false
      }
    }
  }
}
```

The backend reads the JSON from the text content block of the Messages API response. Should the project adopt an SDK later, the SDK helpers set this field automatically and parse the response into the developer's type.